`total_tokens` and `duration_ms` are two fields of `timing.json`, the wall clock timing file for a run of the skill-creator skill in Anthropic's claude-plugins-official repository. According to skill-creator's schemas reference (`references/schemas.md`), both values arrive in the task notification when a subagent task completes. The reference says to save them immediately, since they are not persisted anywhere else and cannot be recovered after the fact.

```json
"total_tokens": 84852,
"duration_ms": 23332,
```